**I've had AI tools make up component names before. With the Mintlify plugin, is Claude just working from whatever it happens to remember about Mintlify?**

No, not according to the plugin's listing in the Claude plugin marketplace. The Mintlify plugin supplies Claude with reference knowledge about the Mintlify platform, and the listing says this material covers every Mintlify component, every navigation pattern and every configuration setting. From it, Claude gets the component syntax and the configuration options it needs when writing or changing pages. The listing describes the knowledge as accurate and the reference as precise; those are the listing's own claims. The built-in reference is also backed by a live lookup into Mintlify's published docs for cases it does not cover well enough.